To see a telemetry destination's most recent error or success with the Anthropic TypeScript SDK, look one level deeper than before. Version 1.22.0, dated 2026-12-16, directed callers to read `last_error`, `last_error_at` and `last_success_at` under `delivery_health.traces` rather than straight from `delivery_health`. Identifying a deleted destination changed as well, since the API's delete response carries `telemetry_destination_id` where `id` used to be.

```text
delivery_health.last_error   ->  delivery_health.traces.last_error
id (delete response)         ->  telemetry_destination_id
```